A genealogy app on Claude Sonnet 5.5 searches census and parish records through tools for many turns. When the user clicks "Write my family story", the developer wants prose only, so the code sends that request with the tool list emptied. The request comes back with a 400 error.

Claude Sonnet 5.5 is a model with preserved thinking, where earlier reasoning stays valid only if what came before it is unchanged. The `tools` array comes before all of the conversation's thinking, so removing tools from it invalidates that thinking and the request fails the Claude API's prefix check.

The fix is to resend `tools` exactly as on the previous request and add this setting to the request body:

```json
"tool_choice": {"type": "none"}
```

That turns tools off for the one request, and the record-search definitions stay in place for later turns.